After describing a "count seats left" function for a community theatre's ticket bot, the Go developer drops the definition straight into the request's tool list and finds that the types do not match.

The definition of a custom tool in the Anthropic Go SDK is a `ToolParam`: a name, a description and an input schema. The `Tools:` field of a Messages API request, however, is a slice of `ToolUnionParam`, a union whose `Of*` fields select the kind of tool. A custom tool goes in the `OfTool` field as a pointer, in the form `anthropic.ToolUnionParam{OfTool: &t}`.

```go
seatsTool := anthropic.ToolParam{
    Name:        "count_seats",
    Description: anthropic.String("Count seats left for a show"),
    InputSchema: anthropic.ToolInputSchemaParam{
        Properties: map[string]any{
            "show": map[string]any{"type": "string"},
        },
    },
}
tools := []anthropic.ToolUnionParam{{OfTool: &seatsTool}}
```

The resulting `tools` slice is passed as `Tools: tools` to `client.Messages.New`.